A screen that goes fully dark is the sign that a Cardputer is ready to be flashed, whereas a reboot into UIFlow shows that the G0 button was let go too soon. The sequence uses two buttons on the back: hold G0 down, tap RST briefly without letting go of G0, wait about one more second, and release G0. According to the m5-onboard skill in the cwc-makers plugin, native-USB boards cannot be flashed without this manual press, because software offers no way to enter download mode.